**Q: If the provider behind our LLM gateway rejects one of the newer request fields, does Claude Code just fail, or does it recover?**

It can often recover without help. An LLM gateway is a service that sits between Claude Code and the model provider, called the upstream. When the upstream rejects certain capabilities, Claude Code can resend the request with the rejected part removed or changed. The covered cases include the `thinking.type` value, mid-conversation system messages, thinking signatures, the advisor tool, `output_config.effort` and `context_management`.

Coverage isn't total. A rejected beta tool field such as `strict` still reaches the developer as a `400`, and some retries need a minimum Claude Code version, such as v2.1.304 for `context_management`. Most of them also depend on the gateway forwarding the upstream's error body unmodified.